The Funnel plugin for Claude is described in its claude.com marketplace listing as bringing "all your marketing data, semantics, and business context to Claude in one trusted integration". Three things are named in that claim: the marketing data itself, the semantics, and the business context. The wording, including the word "trusted", is the listing's own description of Funnel.